Tools and files in Claude Managed Agents each have several parts. For tools, the product offers a built-in toolset and also accepts custom tool definitions. For files, it covers upload, mount paths and session resources. It also covers session outputs, which can be listed and downloaded. Tool results have a defined wire format as part of the tools feature.